**Q: Am I right that the quoting skill in Claude for Manufacturing prices material from real purchases instead of standard cost?**

Yes. The `quote-build` skill in Anthropic's Claude for Manufacturing plugin prices material at what you actually paid on a named purchase order. Labor and machine time are priced against the routing, setup is re-amortized at every quantity break so the price curve explains itself, and margin appears on its own line where you can see it. Before committing to a date, the skill checks that date against real shop load. When a customer counters on price, it revises the quote in place and records what moved and why, which avoids leaving four versions in circulation.